"This app received the following while you were working." A line like that, placed at the top of an application's text, says where an instruction comes from. It matters in Claude API tool loops on Claude Opus 5.6, which might pass over an unattributed operator instruction arriving after tool results. The instruction in question is a mid-conversation `role: "system"` message in `messages[]`, shown here as JSON:

```json
{"role": "system", "content": "This app received the following while you were working. The user switched to terse mode."}
```